**Q: Scheduled task status in Claude Desktop on 3P: where is it shown, and what does it look like?**

Claude Desktop on third-party (3P) shows the status of a scheduled task's latest run on the **Scheduled** page in the Claude tab, on the **Scheduled** page in the Code tab, and on each task's own page. You don't have to open the run to read it. Examples of the status text:

* **Last run failed, will try again**
* **Needs input**
* **Waiting for you to sign in**
* **Didn't run**

The Code tab's **Scheduled** page leaves out a one-time task that has finished until you open the page's sort menu and select **Include completed**.